The `hash` value in a `claude-lock.json` entry is a fingerprint of what `ant apply` (`ant` CLI 1.30.0 or later) last sent to the Claude API, and it lets a later run notice that a file was edited. Edits made outside the files are caught differently. For an agent or a skill, the recorded version is compared with the current one. For every other kind of resource, the comparison uses the `updated_at` timestamp stored in `stamp`.